**Can I tell from the API's report whether a teammate changed a tool's wording or its parameters?**

Not from the pattern name. On the Claude API, the preserved-thinking prefix check (the test that content before a `thinking` block is unchanged, run by models such as Claude Fable 5.1) labels both mid-conversation edits identically:

```
prefix_binding_mismatch
pattern=tool_schema_changed
```

A new sentence in a description earns that label, and so does a modified `input_schema`. The word "schema" in it doesn't narrow the cause. To find out which happened, compare the tool definitions from the request before the break with those from the request that reported it, and read the descriptions as closely as the schemas. An added or removed plain tool gets a different pattern, `tool_set_changed`.